Kenji is scoping a database migration in Claude Code and has the main conversation in `plan` mode. Claude delegates schema research to his custom subagent, whose frontmatter says `permissionMode: acceptEdits`, and Kenji worries that the helper will use that looser mode.

It won't. While the main conversation is in `plan` mode, a subagent stays in plan mode whichever `permissionMode` it sets. The exception is an agent that runs as an agent team teammate under the agent teams rules.

One value still changes something. If Kenji doesn't want the researcher interrupting him, he can set `dontAsk`:

```yaml
---
name: schema-researcher
description: Investigates table usage before migrations
permissionMode: dontAsk
---
```

The subagent remains in plan mode and doesn't prompt him. Any action that plan mode would have asked him to approve is denied instead.